While tracing a scholarship-comparison agent on `claude-sonnet-5`, a developer notices that opening a tab produces no confirmation sentence like the one a click produces. He suspects his return values are being lost.

Nothing is wrong. In the SDK browser toolset class, in beta for Python and TypeScript, the four tab members of a driver (the code operating the browser) have these return values:

| Member | Return value |
| --- | --- |
| `new_tab` | A tab entry |
| `switch_tab` | A tab entry |
| `list_tabs` | A list of tab entries |
| `close_tab` | Nothing |

For all four, what Claude reads is the `browser_state` block and nothing else. The SDK builds that block from the report returned by `_browser_state` (TypeScript: `browserState`), which lists every open tab. If Claude seems misinformed about tabs, that report is the place for him to check.